**Q: All our research resources live in `./modules/research`. How do I hand that whole module the aliased `anthropic` provider, and is there a full sample somewhere?**

Use the `providers` argument on the module block. With Anthropic's Terraform provider, it maps `anthropic` to the aliased block that you want:

```hcl
provider "anthropic" {
  alias           = "research"
  organization_id = var.research_organization_id
  profile         = "research"
}

module "research" {
  source    = "./modules/research"
  providers = { anthropic = anthropic.research }
}
```

An individual resource selects a block with the singular `provider` argument instead. For a complete sample, see `managed-agents/multiple-identities` under `examples` in the `anthropics/terraform-provider-anthropic` repository on GitHub. It shows the full multiple-identity pattern, including a module used twice.